The signature of a single driver method in Claude's browser toolset (beta) draws on two SDK modules. For `navigate` in Python, the context and result types sit beside the base class in `anthropic.tools.browser`, and the input type sits elsewhere. TypeScript splits them the same way, with `@anthropic-ai/sdk/helpers/beta/toolsets` for the first group and `@anthropic-ai/sdk/resources/beta` for inputs. The Python home of input types is `anthropic.types.beta`.

```python
from anthropic.tools.browser import (
    BetaAbstractBrowserToolset20260801,
    BetaBrowserNavigateResult,
    BetaToolsetCallContext,
)
from anthropic.types.beta import BetaBrowserNavigateInput
```